A product analyst at a software firm has been asked to make a small custom app on top of the company's Omni data for the support team. She expects to revise it several times before colleagues see it, and she wants to know whether working from Claude offers anything for apps and unfinished versions.

The Claude marketplace page for the Omni Analytics plugin says that users can "build new dashboards and custom apps." Its tool list includes five entries whose names concern apps and drafts: `getApp`, `getAppDraft`, `patchApp`, `putApp` and `publishDraft`. Three of them name an app, `getAppDraft` names both an app and a draft, and `publishDraft` names a draft alone. These five sit among 24 tools in total. The page lists names only, so it confirms for the analyst which app and draft tools are included.